**What does a full Python script for a Claude Agent SDK session with options look like?**

Build a `ClaudeAgentOptions` object, pass it to `query()`, and iterate with `async for` inside an async function that `asyncio.run(main())` starts:

```python
import asyncio

from claude_agent_sdk import ClaudeAgentOptions, ResultMessage, query

async def main():
    options = ClaudeAgentOptions(
        model="claude-sonnet-5",
        allowed_tools=["Read", "Glob", "Grep"],
        max_turns=8,
        cwd="/path/to/repo",
    )

    async for message in query(
        prompt="Summarize the open TODOs in this repo",
        options=options,
    ):
        if isinstance(message, ResultMessage) and not message.is_error:
            print(message.result)

asyncio.run(main())
```

All three SDK names are imported from `claude_agent_sdk`. The final text is in `message.result`, which the script prints only for a `ResultMessage` that isn't an error. Set `cwd` to a project of your own before running it. The `allowed_tools` list pre-approves those tools, and others remain available.